**The `/advisor` command in Claude Code**

`/advisor` selects the model for Claude Code's deprecated advisor tool, the second model that Claude consults at key moments. Run without arguments, it opens a picker listing the available advisor models. A model can also be passed directly:

```
/advisor opus
```

The command confirms with `Advisor set to` followed by the advisor model name. The selection is saved to `advisorModel` in user settings and persists across sessions, except in certain cases where it applies to the current session only.